`GET /list-services` is the discovery route of the Claude Tag gateway sample (anthropics/claude-tag-wif-gateway-sample). It returns the services that the calling agent's principal may use, the principal being the identity that the gateway's config maps the token to. The route lets the model learn at runtime what the gateway wraps. Both the gateway and the route are named in the custom instructions of the scope whose Access bundle holds the gateway. The sample's README calls this one useful pattern and says an OpenAPI spec is an equally valid shape.